# Pull request: drop the unique constraint on project ID

**Problem.** Our importer loads reports by project and project tag from the Usage and Cost Analytics API (beta header `analytics-usage-cost-2026-08-24`) with the Go SDK. It fails on duplicate keys because the table allows one row per `ClaudeProjectID`. The API can legitimately return a project more than once.

**Cases the schema now accepts**

1. *Identical ID and tag value.* We set `TimeBucketWidth` (`time_bucket_width` in the API), so every period has a row. If we later group by another dimension, every combination will have a row as well.
2. *Identical ID, differing tag values.* Someone set, changed, or removed the project's tag value during the range. The report holds a row for each value that has usage or cost.
3. *Differing IDs.* An upgraded project can be listed under a `claude_proj_` ID and also under a `chan_` ID.

**Changes**

- The key is now project ID, tag value, and period together.
- Names for `chan_` IDs come from Get Project Usage. The old code asked Get Chat Project Usage, which is the wrong call for that prefix.
- The name column accepts missing names. Get Project Usage has a `null` `project_name` for private, deleted, and unnamed projects. Go surfaces this as an empty `ProjectName` (`""`), so the importer tests for the empty string and shows the ID as the label.

**For the other services.** The same missing name arrives as `None` in Python, `nil` in Ruby, and `Optional.empty()` in Java, where the field is `projectName`.

**Known limit.** We might not be able to find names for those private, deleted, or unnamed `chan_` projects.